If you want `/copy` in Claude Code to skip its picker and take the whole response, the setting is `copyFullResponse`. If text selected with the mouse in fullscreen rendering or agent view should stop being copied automatically, the setting is `copyOnSelect`. Claude Code keeps this pair in `~/.claude.json`, its global config, so `~/.claude/settings.json` and a project's `.claude/settings.json` are not the place for them.